A computer's status line and MCP server list survive an organization sign-in in Claude Code unless the organization's console defines its own, and the computer's managed allow rules and default mode are kept as well. This has been the behavior since version 2.1.337. It applies to signing in to an organization managed in Anthropic's Enterprise Admin Console.